Aroha operates a Claude Code self-hosted runner that handles one session at a time, and she wants sessions to work in a checkout she keeps at a location of her choosing. Her first idea was a symbolic link from the usual spot under the base folder, but the repository's path there is not allowed to be one.

Claude Code 2.1.328 added a flag for her case. At `--capacity 1`, `--repository-folder` names the folder that sessions use for a repository, replacing its path under the base folder.

The release also tightened the link check: a runner at `--capacity 1` now refuses a session earlier when the path of a repository that the session pushes to is a symbolic link. Aroha drops the link and points `--repository-folder` at her checkout.